**When a co-browsing session won't come back after a refresh**

Chrome with "Block third-party cookies" turned on, Safari with "Prevent cross-site tracking" turned on, and a browser's privacy mode share one symptom in co-browsing: refreshing the page does not reconnect the session. Allowing third-party cookies in the browser's settings resolves it. The cause is that refresh reconnection in the Zoom Cobrowse SDK depends on third-party cookies, as the `zoom-cobrowse-sdk` skill of the Zoom plugin in anthropics/knowledge-work-plugins explains.